Support staff at a bicycle manufacturer paste Claude project IDs into an internal lookup tool, and about half the searches come back empty.

The tool queries one endpoint, but the Claude Enterprise Analytics API reports two kinds of project separately. A classic project bundles chats. In the new projects experience, a project is one ongoing conversation in which Claude coordinates related work and starts a thread for each task. The ID prefix tells them apart, so the lookup can route on it in Python:

```python
BASE = "https://api.anthropic.com/v1/organizations/analytics"

def endpoint_for(project_id):
    if project_id.startswith("chan_"):
        return f"{BASE}/projects"
    if project_id.startswith("claude_proj_"):
        return f"{BASE}/apps/chat/projects"
    raise ValueError("unrecognized project ID")
```

IDs starting with `chan_` are reported at `/v1/organizations/analytics/projects`, and `claude_proj_` IDs at `/v1/organizations/analytics/apps/chat/projects`, which covers classic projects only.